**Porting batch-resume code to Go, C#, Java or PHP**

Code that detects paused Claude turns in Message Batch results needs some renaming when it changes SDK language. Go and C# capitalize all four fields involved in Resumable Messages (beta): the stop information is `StopDetails`, the pause object is `Resumption`, the value to send back is `Token`, and the output blocks are `Content`. Java and PHP differ from the API names in just one of the four, writing `stopDetails` for `stop_details` while keeping `resumption`, `token` and `content`.